A graduate student has let Claude Code edit her simulation code for an hour, and she tweaked a few files by hand along the way. Before committing, she scrolls back through the conversation trying to list every file that was touched.

The `/diff` command in Claude Code gives her that view directly. It reviews the changes in the working tree, the checked-out files she is working in, including the edits Claude has made so far.

```
/diff
```

It belongs to the stage before shipping a change: run `/diff` to see what changed. If she then wants those changes checked for correctness bugs, that is a different command. `/code-review` reviews the current diff for such bugs and can apply its findings with `--fix`.